`enabled: true` on the `web_fetch` or `web_search` entry of `configs` switches that web tool on for a Claude Managed Agents agent. The `configs` array sits inside the `agent_toolset_20260401` item of the agent's `tools`. Make this change only if the job, as described, needs the web. A general-purpose or open-ended agent keeps both entries at `false`, and the user is told how to turn them on.

```typescript
configs: [
  { name: "web_fetch", enabled: true },
  { name: "web_search", enabled: true },
]
```